**`!fork` and opening threads from within a Claude Tag thread**

Running `!fork` in an existing Claude Tag thread continues the current discussion in a fresh thread. Claude Tag is Claude in Slack, where each thread runs its own session.

```text
!fork
```

A separate technique covers a different need. To start several independent tasks from inside a thread, ask Claude to open a thread for each of them. `!fork` suits one ongoing discussion, and the request to open threads suits multiple independent tasks.